**The name as the thing to verify: a Claude Fable 5.1 system prompt pattern**

This system prompt pattern encourages Claude Fable 5.1 to search at `low` effort, where it tends to answer from memory. Its premise is that recognizing a name differs from knowing its current state. It covers unfamiliar names and names from areas that shift within months, and it applies even when the model has some background, because partial background makes an out-of-date answer sound authoritative. It opens:

```text
When a query centers on a name you do not confidently recognize, or recognize from a fast-moving area like AI models and developer tools where the landscape shifts within months, the name itself is the thing to verify
```